Halima builds the help desk tools for an online furniture shop. Her support staff keep telling customers to move further down the page to find a delivery form, and she wants to know whether an agent could do that scrolling for them. She is working with the Zoom plugin for Claude, a partner-built plugin in the anthropics/knowledge-work-plugins GitHub repository for planning, building and debugging Zoom integrations.

The feature she needs is called remote assist. The Remote Assist example page of the plugin's cobrowse-sdk skill says that it "allows approved agent interactions (for example, scrolling) during active sessions." Two conditions apply to her design: the agent's interaction must be approved, and it takes place while a session is active. Scrolling is given as one example of such an interaction. For more detail, the page points to the official Features and API references.